**Q: My backup job for Claude Desktop on third-party (3P) copies `%APPDATA%\Claude-3p\` on Windows. That's the data folder, isn't it?**

It was in Claude Desktop versions earlier than 1.5186.0, which stored the application data under `%APPDATA%\Claude-3p\`. The Windows location is now `%LOCALAPPDATA%\Claude-3p\`.

On first launch after an update from one of those earlier versions, the app moves the existing directory to `%LOCALAPPDATA%` automatically. It skips the move if `%LOCALAPPDATA%\Claude-3p\` already exists.

Update your backup job, along with any external tooling or endpoint policies that reference `%APPDATA%\Claude-3p\`. With the MSIX installer, data from versions earlier than 1.5186.0 can also remain in `Roaming\Claude-3p\` under `%LOCALAPPDATA%\Packages\Claude_pzs8sxrjxfjjc\LocalCache\`.